Amara builds pitch decks for an advisory firm. In PowerPoint she can see Claude listed under "My Add-ins", but there is no button for it in the ribbon. She asks the administrator who deployed the Claude Office add-in what went wrong.

According to the debug command of Anthropic's claude-for-msft-365-install plugin, this symptom points at the manifest, the XML file that describes the add-in to Office. Its `<Hosts>` element may not include the Office app in question, which in Amara's case is PowerPoint.

The manifest has two `<Hosts>` lists, and the administrator has to check both: the top-level one and the one under `<VersionOverrides>`. Looking at only one list can miss the omission, so he reads through each and confirms that the app appears in it.